The `postgres` service is where `pg_dump` runs for the pre-upgrade backup of self-hosted Claude Managed Agents on Docker Compose. From the old Compose directory, these commands dump the database and encrypt it with the `age` tool and the public key in `cma-backup.agepub`:

```bash
set -o pipefail
docker compose exec -T postgres sh -c 'pg_dump -U "$POSTGRES_USER" -d "$POSTGRES_DB" -Fc' \
 | age -r "$(cat cma-backup.agepub)" -o cma_server-<old-version>.dump.age
```

Change `<old-version>` to the number of the release you're upgrading from. `$POSTGRES_USER` and `$POSTGRES_DB` stay exactly as written.